**Questions about Claude Code messages and indicators that changed in October 2026**

**Is the "5-hour limit" a different window from the "session limit"?**
They are two names for the 5-hour usage window. Claude Code 2.1.312 (October 27, 2026) replaced "session limit" with "5-hour limit" in usage limit messages. In the VS Code extension, that release also changed the reset to a time on the clock, as in "Resets at 3:10 PM".

**What does `claude purge` remove?**
It deletes data on the computer where it runs. Version 2.1.311 (October 26, 2026) changed the command to say so, and to say that it does not delete anything stored by Anthropic.

**Why did Claude name a host to allow after a fetch failed in a cloud session?**
Version 2.1.312 improved WebFetch errors there. When a host fails to resolve, the error explains that the host may lie outside the allowed network domains, and Claude then names it.

**Why is `ultrathink` sometimes shown without its rainbow?**
Version 2.1.311 limited the rainbow to places where the keyword is able to raise effort. A quoted "ultrathink", or one inside a file path, gets no rainbow.

**What does the keyword do when it is active?**
In the interactive terminal, 2.1.311 made `ultrathink` run its turn at xhigh effort on Opus 5.5, Sonnet 5.5, Haiku 5.5 and Fable 5.1 through Anthropic's API. If it is typed while Claude is still working, the remainder of that turn is raised.